**Onboarding memo: how our services ask Claude to think**

Welcome to the team. You will see the same setting in all of our Claude Messages API calls, `thinking` set to `{"type": "adaptive"}`, and this memo explains it.

That value turns on adaptive thinking. We never state how many tokens Claude may spend on reasoning. Claude looks at each request and settles whether to think and for how long. Our queue mixes one-line lookups with tangled scheduling problems, which is the kind of traffic the feature fits: the lookups return quickly and the tangled ones get worked through. It fits agents too, since one step may need reasoning that the next does not.

We write the setting explicitly because some models think by default and others think only when asked. With it in place, one request body works on both kinds. These model IDs support it:

- Opus: claude-opus-5-6, claude-opus-5-5, claude-opus-5, claude-opus-4-8, claude-opus-4-7, claude-opus-4-6
- Sonnet: claude-sonnet-5-6, claude-sonnet-5-5, claude-sonnet-5, claude-sonnet-4-6
- Haiku: claude-haiku-5-5
- Fable: claude-fable-5-2, claude-fable-5-1, claude-fable-5
- Mythos: claude-mythos-5-2, claude-mythos-5-1, claude-mythos-5, claude-mythos-preview

Please start new features at the default behavior, in which Claude thinks as much as the request and the model's default effort (its thinking-depth setting) call for. Change it once your own tests show too much or too little thinking. Four situations justify an adjustment: Claude reasons at length on requests that don't need it, it gives a quick and shallow reply where care was required, only some turns of a conversation are hard, or the model you call answers without thinking unless asked.